One clue solved a stubborn mismatch for a developer at a coworking-space booking service: the JSON being hashed for an Anthropic access record contained the number 17. Leaves in Claude Platform's Access Transparency transparency log (beta) contain no numbers anywhere, so that digit pair meant that `transparency_log_leaf_index` had leaked in. A leaf is the hashed form of an event and keeps only its version's fields. Other served fields, `workspace_uuid` and `transparency_log_leaf_index` among them, are ignored.

The remaining JSON must be canonical under RFC 8785: object keys sorted, no insignificant whitespace, and minimal string escaping. A value such as `Trust & Safety` keeps its plain ampersand. String values are taken byte for byte from what the Activity Feed served, and that covers `created_at`, `accessed_at` and `reason_code`, so the developer also removed a step that reformatted those values.